**Q: New to this. Does REVIEW.md need a special syntax, and can I use it to make Code Review lay out its output differently?**

You write `REVIEW.md` in freeform Markdown, so ordinary headings, sentences and lists work:

```markdown
# Review instructions

## Cap the nits

Report at most five Nits per review.

## Always check

- New API routes have an integration test
```

Layout is out of its reach. The file changes what Claude Code's Code Review finds and reports, but it doesn't change the format of the review. Use it to redefine severity, cap Nit comments, skip paths, add team rules or require evidence for findings. Some of these instructions need the root `REVIEW.md` on a protected default branch.